**Is writing tests first worth the extra steps when Claude Code writes the code anyway?**

*Seems to me that if the AI does the implementation, tests up front are just ceremony.*

They do useful work. A test-driven approach with Claude Code often produces more robust code, because the tests give Claude clear success criteria to work toward. In that workflow you show Claude the relevant files, have it brainstorm test cases, choose the most relevant ones for it to write, and then ask for code that passes them. Claude iterates on the implementation until every test passes, so it has a concrete definition of done. The word is "often" rather than "always", but the reason for the improvement is those explicit criteria.